**A flag for crossing 200k tokens**

To mark the point where the latest API response in a Claude Code session goes past 200k tokens, a status line script can check a single flag in its stdin JSON. The total behind that flag adds input, cache and output tokens together. The 200k line stays the same whatever the size of the context window in use. The flag is named `exceeds_200k_tokens`.

```json
{ "exceeds_200k_tokens": false }
```